During a workshop on building an autonomous citation checker for a university press, the instructor prefers that attendees skip the browser sign-in and use a secret key they each generate. Claude Managed Agents (beta) on the Claude API supports this as one of its authentication options. Each attendee creates a Claude API key and then sets it as an environment variable:

```bash
export ANTHROPIC_API_KEY="sk-ant-..."
```

No extra wiring follows, because the Claude SDK and the `ant` CLI both read `ANTHROPIC_API_KEY` automatically. The instructor adds one warning before the break. That `export` line covers the current shell session only. Anyone who opens a second terminal tab after lunch starts without the key there and must set it again. Making it apply to every new shell, or setting it on Windows, is a separate step.